**Flexport plugin: booking tools**

The Flexport plugin in the Claude marketplace lists 16 tools, and two of them are booking tools: `rates_instant_book` and `rates_book_without_rate`. Both carry the `rates_` prefix, which they share with the plugin's quote and pricing tools. Creating freight bookings is one of the tasks that the Flexport listing says the plugin helps users with.